A parking-garage kiosk assistant checks free spaces, then a rate table, and it should weigh the first result before asking for the second. The operator's developer has two candidates, Claude Haiku 5.5 and Claude Haiku 4.5, and asks which needs less setup on Microsoft Foundry (hosted on Azure).

The relevant feature is interleaved thinking, which is thinking between tool calls. For Claude Haiku 5.5 its status is Available, and the Messages API has it on by default as part of adaptive thinking. For Claude Haiku 4.5 it is in beta and works only when the request combines extended thinking, which is deprecated, with the `interleaved-thinking-2025-05-14` header.

Claude Haiku 5.5 is the choice that avoids both requirements. The same split between the two models holds on Microsoft Foundry (hosted on Anthropic) and on Claude Models on Google Cloud (Google managed).